**Hand off the conversation, or hand off a duplicate**

Aisha is deep in a Claude Code conversation about a database migration. In the morning she wants a side task handled while she keeps discussing the schema. In the afternoon she wants her terminal back while Claude finishes the job.

Claude Code has two commands that move work from the current session into a background session, a conversation that keeps running without a terminal attached. `/fork` sends a copy to the background while she keeps working in the original, so it suits the morning. `/background` sends the current conversation itself and frees the terminal, so it suits the afternoon. Either way, the background session appears in agent view, the research preview screen opened with `claude agents`. If agent view is turned off, `/fork` starts a forked subagent instead of copying the session.